**Why idle sessions move to Archived sessions**

After 14 days with no activity, a session in the Claude Code VS Code extension moves to **Archived sessions** on its own, unless it's open, unread, or part of a group. The archive isn't permanent storage, since Claude Code's automatic cleanup deletes archived sessions too. If 14 days is too short or too long for you, or you don't want automatic archiving at all, adjust the `archiveInactiveSessions` setting.